An internal tools developer at a retailer has built a way for Claude to reach the company's home-grown inventory system and asks Samir, the Claude Enterprise administrator, to approve it. Samir has only ever added familiar apps like the drive and the wiki, and he cannot tell what he would be agreeing to.

What the developer built is a custom connector. A connector gives Claude access to another application, and custom ones are built and added using remote MCP. MCP is the open standard that connectors are built on.

Samir should learn how a custom connector is built and added through remote MCP before he says yes, so that he knows what he is approving. He then faces the same decision as for any connector: which groups get it, and, where the connector offers the choice, whether at read-only or read-write depth.